**I thought I'd finished connecting Claude Code to Claude Models on Google Cloud (Anthropic managed), but when I start it, it wants me to log in. And `/status` says nothing about Google Cloud. What did I miss?**

Both symptoms, a login request and an `API provider` line in `/status` that lacks `on Google Cloud`, call for the same three checks:

- **Provider switch**: `CLAUDE_CODE_USE_ANTHROPIC_GOOGLE_CLOUD` must be `1`.
- **Version**: `claude --version` must print 2.1.307 or later.
- **Other provider variables**: remove `CLAUDE_CODE_USE_BEDROCK`, `CLAUDE_CODE_USE_FOUNDRY`, and `CLAUDE_CODE_USE_ANTHROPIC_AWS`. Look for them in your shell and also in your settings files.

You don't need to touch `CLAUDE_CODE_USE_VERTEX`, which can stay set. Restart Claude Code after changing any variable, then run `/status` again.